**`respectGitIgnore`, `files.exclude`, and selected text in the Claude Code VS Code extension**

`respectGitIgnore` is a Claude Code VS Code extension setting that, together with VS Code's `search.useIgnoreFiles`, filters selections in files git ignores. Both are on by default. The extension normally adds selected text to your chat panel message, but while both settings are on it adds at most a git-ignored file's path. Workspace files matching `files.exclude` or `search.exclude` get the same path-only treatment.

The filter covers the chat panel only. With the Claude Code CLI running in VS Code's integrated terminal, Claude can receive text selected in these files.